**Q: One of my calls to the Claude API's Workspaces endpoints came back with HTTP 400 and the code `workspace_policy_violation`. What did I do wrong?**

Your request broke a rule in your organization's Workspace Policy. The Workspaces API returns `workspace_policy_violation` with HTTP status 400 in that case. Read the error message first, because it says which rule was broken. The policy itself can be viewed in the Console, where an organization admin can both see it and change it. That leaves two options: adjust the request so that it satisfies the rule named in the message, or ask an organization admin to review the policy in the Console and change it if the rule should be different.